An error that quotes `anthropic-efs:<organization id>` with only one colon means that the earlier Terraform apply for a customer-held Enterprise Frontier Safeguards (EFS) bucket on Amazon S3 had no `user_profile_id`, so the rerun should omit it. A second colon would introduce the user profile ID to pass. The halted apply altered nothing. New ids can be forced, but the role names change with them, and Anthropic loses access to a bucket that has already passed "Test setup". The remembered value lives in `terraform_data.first_external_id`, a state-only resource, and the forcing option is `-replace=terraform_data.first_external_id`.